**Interview question with a model answer: three long files, one Claude prompt**

*Question.* You must send three long, complex files to a current Claude model, such as Claude Opus 5.6, and get an answer that rests on their content. How do you build the prompt?

*Model answer.* I would begin with structure. The files form a natural hierarchy, so I nest them: one `<documents>` wrapper, with each file in `<document index="n">`. I keep the tag names descriptive and identical to those in our other prompts.

Next is the position of the question. It goes after the files. Tests showed that a query at the end can lift response quality by up to 30 percent, and complex, multidocument inputs like this one benefit especially.

Third, I split the request into two steps. Claude quotes the relevant parts first and then does the task based on those quotes, which helps it concentrate on what matters and ignore the rest.

*Follow-up: can these be combined in a single prompt?* They can. A sample prompt for diagnostic support does it, shown here in outline with the second and third documents shortened:

```xml
You are an AI physician's assistant. Your task is to help doctors diagnose possible patient illnesses.

<documents>
  <document index="1">
    <source>patient_symptoms.txt</source>
    <document_content>{{PATIENT_SYMPTOMS}}</document_content>
  </document>
  <document index="2">...</document>
  <document index="3">...</document>
</documents>
```

A role and task open it, and three indexed documents fill the middle. The closing instruction tells Claude to find relevant quotes and place them in `<quotes>` tags, then to list the information that would help the doctor diagnose the symptoms in `<info>` tags.